**Writing a switch statement over `sensitivity_labels.type` for my Inference hooks server. Which cases exist, and which extra fields come with each?**

Four cases. Inference hooks, available only to Claude Enterprise organizations, send a file frame when a file check (in beta) covers an upload. Inside it, `file.sensitivity_labels` reports Microsoft Purview sensitivity labels, also called MIP labels.

- `found` adds `labels`, a list of 0 to 16 labels in no set order. An empty list means Anthropic found no label.
- `unreadable` adds `reason`.
- `not_checked` adds `reason`.
- `not_applicable` adds nothing.

Neither `found` nor `not_applicable` has a `reason` field, so read it only in the other two branches. Because order isn't set, loop over every label instead of taking the first. A file in which no label was found looks like this:

```json
{
  "type": "found",
  "labels": []
}
```